**Array and object values in the Linux `managed-settings.json`**

`managed-settings.json`, the Linux managed file for Claude Desktop on third-party (3P), is real JSON, so array- and object-typed keys use native JSON values:

```json
{ "inferenceCustomHeaders": { "X-Tenant-Id": "acme" } }
```

The app also accepts string-encoded values in this file, meaning JSON stored inside a string. That allows a profile generated for another platform to be reused on Linux.